After two departments merged, Tomáš, an operations lead, has to rethink who signs off on which documents in wflow.com. Some routes need rewriting, a few need copying, and one has to be invented from nothing.

The `approval-paths` skill in the Wflow plugin for Claude addresses this work. An approval path is an approval template in wflow.com, and the skill can design, review, export, bulk-edit, create and copy such paths. It works through the wflow MCP, so the wflow MCP server is required.

The skill has four branches. For the new route, Tomáš uses branch (A), a guided design from scratch that ends in an Excel file of paths. For the existing routes, the same skill covers review, bulk editing and copying.